After a rebrand, a growth analyst asks how many users the renamed product has. The tables still store the old name, several identifiers could count as a "user," and her message includes an acronym nobody has defined.

The Business Context part of Anthropic's warehouse skill skeleton, published June 3, 2026 in "How Anthropic enables self-service data analytics with Claude," has a place for each issue. Entity disambiguation, marked MUST CLARIFY, records terms that can mean several entities and notes which "users" identifier gives accurate counts and which ones inflate them. Where deprecated product names survive as frozen values in the data layer, the rule is to "write with the new names, filter with the old." For unfamiliar terms, Claude is told to search internal docs and not guess.